The module path of the `ant` CLI, Anthropic's command-line tool for the Claude API, is `github.com/anthropics/anthropic-cli/v2` as of version 2.0.0. The suffix follows a Go rule: a module at major version 2 or later must have a path that ends in that version. The change affects installs through Go, which now read:

```bash
go install 'github.com/anthropics/anthropic-cli/v2/cmd/ant@latest'
```

The path without `/v2` still resolves, silently, to the latest v1 release.